# How to collect skill scan results from Claude Desktop on 3P

Skill scanning in Claude Desktop on third-party (3P) checks the skills that users create or upload for signs of malicious content. From version 20.10192.0 it also checks uploaded plugins. The Enterprise Admin Console doesn't display the outcomes, so an administrator who wants them routes them to the organization's own OpenTelemetry collector.

1. **Point the app at the collector.** Set `otlpEndpoint`. Claude Desktop then sends scan records there as log records.
2. **Check the log level.** While `otlpDesktopLogLevel` is `off`, no scan records are sent.
3. **Match on the log body.** Two values identify scan records:

   | Scanned item | Log record body | Version |
   | - | - | - |
   | Skill | `custom3p_skill_scan_completed` | |
   | Plugin | `custom3p_plugin_scan_completed` | 20.10192.0 or later |

4. **Decide whether to store the summary.** Each record identifies the user and carries the name of the skill or plugin, the result, and the scanning model's summary when one exists. That summary can quote the skill or plugin, and turning content capture off doesn't stop Claude Desktop from sending it. Dropping the `scan_summary` attribute in the collector keeps it out of your backend.

**What won't arrive.** With scanning on, the app refuses skills and uploaded plugins that fall outside its size and file type limits. The user is told the reason, but no scan record is sent, so these refusals don't appear among the collector's scan records. Files that a scan skips, such as PNG and JPEG images and PDFs, aren't subject to those limits.